Taking a protected channel out of Claude Tag (beta API, Claude Enterprise organizations only) with Terraform costs at least two applies: one to turn the protection off and another to do the removal. Combining them fails, since the provider checks what state holds and ignores the value you just typed into the configuration. The argument that works this way is `deletion_protection` on `anthropic_beta_claude_tag_slack_channel`.